Before each tournament, an esports league feeds a list of Slack conversation IDs to a script that prepares them for Claude. One ID, a four-person chat among referees, fails with `400`, while a similar chat among casters returns `200`.

Both are group direct messages, and a Set Up Slack Channel request can't set one up. The Claude Tag API, a beta for Claude Enterprise organizations only, answers as follows:

| Setup request for a group direct message | Result |
| --- | --- |
| It isn't set up yet | `400` |
| The request sends settings | `400` |
| It's already set up and the request has no settings object | `200`, as for a read |

The casters' chat was already set up, which happens when Claude is used in a group direct message, and the request carried no settings object. That `200` only returned the existing record. The script should drop the referees' chat from its list.